`getYTDUsage()` computes year-to-date (YTD) Zoom Video SDK usage in the partner-built Zoom plugin's minutes-calculation guide (anthropics/knowledge-work-plugins). It calls `calculateMonthlyUsage(year, month)`, the guide's per-month usage function, for January through the current month, awaits them in parallel with `Promise.all`, and sums sessions and participant-minutes (each participant's session duration, added together). The result holds YTD totals with an estimated cost, a monthly breakdown, growth rates and average monthly usage.

```javascript
const monthPromises = [];
for (let month = 1; month <= currentMonth; month++) {
  monthPromises.push(calculateMonthlyUsage(year, month));
}

const monthlyResults = await Promise.all(monthPromises);

const ytdTotals = monthlyResults.reduce((acc, month) => {
  acc.totalSessions += month.totalSessions;
  acc.totalParticipantMinutes += month.totalParticipantMinutes;
  return acc;
}, { totalSessions: 0, totalParticipantMinutes: 0 });
```